Before each new turn, an interior-design chatbot tidies its history: it shortens older user messages and swaps the tool list to match the current room. The developer also returns Claude's earlier reasoning in `messages` and wonders whether Claude can still use it after all that rewriting.

The answer comes from preserved thinking, the set of checks that determine whether Claude can use thinking blocks sent back from earlier turns. A thinking block is the part of a Messages API response that holds Claude's reasoning. Changing the system prompt, the tools or earlier messages can make later thinking blocks invalid, so both tidying steps are risky. The basic pattern appends the whole response and sends its blocks unchanged, even empty ones. In Python, where `first` is the earlier response:

```python
messages.append({"role": "assistant", "content": first.content})
```

Any history edit should be checked against the preserved thinking rules before it ships.